**Is there a depth limit on values returned from Claude Code workflow scripts?**

Yes, the limit is 28,000 levels of nesting. Claude Code 2.1.299 (October 14, 2026) changed both plugin hooks and workflow scripts to refuse a value they hand back when it nests deeper than that, and the refusal comes with an error that names the limit.

If you remember a larger number, it is the old one: workflow scripts allowed 100,000 levels before this release. A workflow script that handed back a value nested between 28,000 and 100,000 levels deep was within the earlier limit but gets the error on 2.1.299, so it needs to return something shallower.